# Who can manage Claude Tag's Federated agent access, and how much it can hold

Claude Tag's Federated agent access connects four kinds of systems: a gateway, an AWS role, a Google Cloud identity, and an authorization server. These federated connections are managed on the **Federated agent access** page, which sits under **Claude Tag** in the admin settings sidebar.

Two kinds of people can change these connections: an organization Owner, and an admin who holds full Claude Tag management permission. A channel manager cannot connect a gateway, cloud role, or authorization server, and neither can an admin whose Claude Tag permission covers specific channels only. Those accounts get the message "This needs full Claude Tag management permission. Ask an organization owner." The navigation item is hidden from them as well.

A missing page has a second possible cause. Federated agent access isn't available to organizations whose compliance configuration excludes it. To tell the two causes apart, ask an Owner or a full-permission admin to open the page. If they can't find it either, the compliance configuration excludes the feature.

Capacity is fixed at 5 registered addresses per organization, and gateways are not the only things counted. When an authorization server is connected, its audience address, meaning its **Issuer URL** value or its token endpoint, is registered as a gateway too. It takes one of the 5 places and shows up in the **Gateways** table with the label "Used by a connected authorization server. Manage it from the Authorization servers section."

Within one organization, each address plays a single role. It is either a gateway or a token endpoint, never both.